A draft recommendation on a prior authorization request should follow the current decision policy, not outdated or hardcoded logic. To enforce this, Claude is instructed to make no decision until it has read the policy file, and then to apply that file's decision rules in the evaluation order it specifies. The file is `rubric.md`. The requirement is labeled critical, under decision policy enforcement, in the Intake & Assessment subskill of Anthropic's Prior Authorization Review skill (anthropics/healthcare GitHub repository).